**Why code should validate Claude's text after a prefill is removed**

After moving to a model such as Claude Opus 5.6, which rejects prefills (final `assistant` messages that Claude continues), a program should verify the reply before using it. A prefill fixed the opening of the response. Its replacement, an instruction in the Messages API system prompt, carries no such guarantee. This Python check applies when the `system` field asked for only a multiple-choice letter:

```python
text = next(block.text for block in message.content if block.type == "text")
if text.strip() not in ("A", "B", "C"):
    print("Unexpected answer:", text)
```